Environments Work endpoints are what you call directly to build your own self-hosted worker for Claude Managed Agents (beta) when you want more control than the `ant` CLI or SDK workers offer. Your implementation takes on what the SDK workers do. Its duties include acknowledging each work item, sending heartbeats, and downloading the agent's skills. It must execute only the tool calls permitted by the session's permission policy, return each result as a `user.tool_result` or `user.custom_tool_result` event, and stop the item at the end.